Priyanka, a retired nurse planning a family reunion, returned to a Claude chat to log in to a hotel site. Earlier she had seen a button for stepping in herself, and now it was gone. She wondered whether she had broken something.

The missing button has a simple cause. In Claude's cloud browser, a browser that runs on Anthropic's servers (in beta, rolling out gradually on Pro, Max, and Ultra plans), "Take control" shows only while a page is open in the browser. If the browser has stopped, the remedy is to ask Claude to open the page again. Priyanka can type a request such as "Please open the hotel page again," open the browser from its card, and select "Take control." Claude can see what she enters, and it stays signed in as her in that chat unless she signs out before handing back.